**`claude-opus-5-6` and the prefill rule**

`claude-opus-5-6` answers a prefilled Messages API request with a 400 error. A prefill is an `assistant` message that the developer writes and places last in `messages`. Only Claude 4.5 and earlier models can accept one, and every other model rejects it in the same way. The API version has no influence on this. Position decides what counts: a developer-written `assistant` message earlier in the list isn't a prefill, so this Python history doesn't contain one.

```python
messages = [
    {"role": "user", "content": "Hello, Claude"},
    {"role": "assistant", "content": "Hello!"},
    {"role": "user", "content": "Can you describe LLMs to me?"},
]
```